**Q: Naming rules for scripts, docs and config files in a Claude Code plugin?**

The plugin-structure skill in Anthropic's plugin-dev plugin covers these as supporting files. Scripts get descriptive kebab-case names (lowercase with hyphens) and an appropriate extension, for instance `validate-input.sh`, `generate-report.py` or `process-data.js`. Documentation uses kebab-case markdown files, such as `api-reference.md`, `migration-guide.md` and `best-practices.md`. Configuration files are the group where you don't pick a descriptive name of your own. They keep the standard names `hooks.json`, `.mcp.json` and `plugin.json`, with the leading dot being part of the MCP file's name.